# How to read and build a Workflow tool input in the TypeScript Agent SDK

The `Workflow` tool runs a dynamic workflow, which is a script that orchestrates many subagents in the background and hands back one consolidated result. It is available in Agent SDK v0.3.149 and later.

**1. Identify the script.** `WorkflowInput` needs at least one of three fields:

- `script` holds the workflow inline.
- `name` refers to a built-in workflow or one saved in `.claude/workflows/`, and it is resolved to a script.
- `scriptPath` is the path of a script file on disk, for instance the `scriptPath` that an earlier run returned. It wins over `script` and `name`, and Claude Code rejects it with an error if `Read` is missing from the session's tools.

**2. Open an inline script with its metadata.** The script must begin with `export const meta = { name, description }` written as a literal. The body comes next and uses `agent()`, `parallel()`, `pipeline()` and `phase()`. Adding an optional `phases` array to `meta` groups agents under named stages in the progress view.

**3. Leave out `title` and `description`.** Both input fields exist in the type, but they are ignored because the `meta` block sets those values.

**4. Pass parameters through `args`.** The script sees this value as a global called `args`, which suits named workflows that take a research question or a list of file paths. Any JSON value is accepted, although the published typings render the field as an object map. Arrays and objects go in as real JSON and never as a JSON-encoded string. Here is an input for a saved workflow named `review-files`:

```json
{ "name": "review-files", "args": ["src/a.ts", "src/b.ts"] }
```